**If I delete a Draining storage destination and change my mind, can I restore it?**

*EFS with an S3 bucket. No workspace uses it anymore.*

No. A delete can't be undone, so decide before you start. In Enterprise Frontier Safeguards (EFS, in beta), **Draining** means that no workspace uses the Amazon S3 bucket now, but one did. Deleting its storage destination, which is Anthropic's record of the bucket, is how you end Anthropic's use of it.

Check first that you're allowed to. Claude Platform on AWS blocks the delete once a workspace has used the destination, and Claude Platform allows it only when Anthropic's records show internal-tools-only use of Claude. An organization that can't delete should talk to its Anthropic account team before removing Anthropic's access to the bucket.